Most actions in the Claude computer use toolset (`computer_toolset_20260801`) need no picture in their `tool_result`. After a `left_click` or `type`, a short acknowledgment such as `[{"type": "text", "text": "OK"}]` suffices, and coordinates returned for `cursor_position` are text as well. An image block, such as `{"type": "image", "source": {"type": "base64", "media_type": "image/png", "data": "..."}}`, is required for just two members: `screenshot` and `zoom`.